High-Level Design is the second step in the five-step framework of the system-design skill, part of Anthropic's Engineering plugin in the anthropics/knowledge-work-plugins repository. The step covers four items: a component diagram, the data flow, the API contracts and the storage choices. It comes after Requirements Gathering and before the Deep Dive, where data models and API endpoints are designed.